**The token count fails after adding tool search**

A developer on a logistics dispatch agent wants a before-and-after input size for an optimization. Her script measures requests with the Claude API token-counting endpoint. It worked for the old request, but the new one, which adds tool search so that tool definitions load on demand, is rejected.

The cause is that the token-counting endpoint rejects server tools, and tool search is one. To measure such a request, she sends it as a real model call with `max_tokens: 1` and reads the billed input from the usage meters: `input_tokens`, `cache_creation_input_tokens` and `cache_read_input_tokens`. Capping the output at one token keeps the generated part minimal.

Unlike a count, this measurement runs the model. It is a paid call, if a tiny one, so she should treat it as spend when scripting it.